An ethicist is invited to sit on the independent panel overseeing a blinded trial. Before accepting, he asks how big the group is, how often it meets and what it actually does.

The clinical-trial-protocol skill in Anthropic's anthropics/healthcare repository describes this panel, the data and safety monitoring board (DSMB), in its guidance for protocol Section 10.6. A DSMB has 3-7 independent experts drawn from clinical, biostatistician and ethicist roles, and it operates under a formal charter. Meeting frequency appears as a placeholder, `[Quarterly/semi-annually/annually]`, for each protocol to fill in. Closed sessions deal with unblinded data, and open sessions deal with blinded data. Members review unblinded safety and efficacy data, assess benefit-risk and evaluate the stopping rules. They then recommend whether to continue, modify or terminate the study.